`PresentationComponent`, defined in `commerce_common/presentation.py` of anthropics/commerce-agents, is the spec for a UI component, and each component has exactly one. It names four things: the tool, the `component` string that the host renders, the `payload_model` that validates the tool's arguments, and the `enrich` hook that joins in server-side data. The shopping and merchant roles each keep their payload models in `tools/presentation.py` and their enrich hooks in `enrichment.py`, collected in `PRESENTATION_COMPONENTS`.